**Downscaling and the code execution sandbox**

Downscaling shrinks an image to the detail the task needs before it enters Claude's context, which lowers the cost of image-heavy Claude API requests. For tables and PDFs, the matching lever is the Files API combined with code execution, the sandbox in which data can be extracted or computed. That pairing has a condition: a task with nothing to extract or compute gains nothing from the sandbox, which then only adds tokens.